# Design note: a shared conversation store and model router for Claude Haiku 5.5

**Context.** Our service holds conversations for several customers in one store and calls the Messages API through more than one account. A router can move a conversation between Claude Haiku 4.5 and Claude Haiku 5.5. We want to preserve thinking blocks, the content blocks in which the model's reasoning travels from turn to turn.

**Decision 1: record the producing account with each conversation.** Replaying a stored Claude Haiku 5.5 conversation through another, unlinked account loses the reasoning in its thinking blocks. Each record therefore carries the account that created it, and the replay path uses that account.

**Decision 2: the store only appends.** We will not rewrite old messages, revise the `system` prompt, or alter `tools` partway through a conversation. A Claude Haiku 5.5 thinking block depends on everything in front of it staying as it was, and an edit to any of those three parts ends its validity.

**Decision 3: the router forwards the full history.** When a conversation changes models, whether by routing or by fallback, the next request still contains the whole history. Moving from Claude Haiku 4.5 up to Claude Haiku 5.5 retains the conversation's reasoning.

**Accepted limitation.** The opposite move does not retain Claude Haiku 5.5's reasoning. Requests to Claude Haiku 4.5 have those blocks dropped by the API, with no error, because that model can't read them. The router needs no filtering step to avoid an error here and continues to send everything.